A wedding photographer on Claude's Pro plan spends most days away from a desk and wants to ask about booking emails from his phone. His mail is on Outlook.com.

The Microsoft 365 connector fits, and the personal account is chosen in Claude on the web. The steps are:

1. Find Microsoft 365 in the list of connectors and click "Connect."
2. Choose "Personal account."
3. Sign in with that account when prompted.

Once Microsoft 365 is connected to his Claude account, he can also use it in Claude for iOS and Claude for Android. One setup session on the web is what lets him ask from a venue, "What time did the couple say the ceremony starts?"

Personal Microsoft accounts can be connected on Free, Pro, Max and Ultra plans with no admin involved; Team and Enterprise plans aren't shown the option.